Turning an authorization `code` into tokens for the Zoom Team Chat API is a job for the server. The request looks like this in Node-style pseudo-code:

```js
// POST https://zoom.us/oauth/token
// grant_type=authorization_code&code=...&redirect_uri=...
// Authorization: Basic base64(client_id:client_secret)
```

Three parameters travel with the POST: `grant_type` set to `authorization_code`, the `code` itself, and `redirect_uri`. The `Authorization` header carries `client_id:client_secret` in base64. This is the "Token Exchange (Server Side)" step of the Team Chat OAuth setup example in the partner-built Zoom plugin for Claude.